For an amateur soccer league's fixture planner, a developer wants three honest labels after an organizer changes course: "Stopping," "Stopped," and "Working on the new request." What should trigger each one?

An interrupt in Claude Managed Agents (beta) unfolds in three steps that match those labels. Suppose the app sent `user.interrupt` followed by a `user.message`.

1. The agent applies the interrupt. A model response in progress stops immediately, but running tool calls can delay this step.
2. The `user.interrupt` event appears on the session's event stream, and the interrupted turn ends with `session.status_idle`.
3. The agent begins its next turn with the `user.message` sent after the interrupt.

One exception affects the second label. If workflow runs are open, a run that's running can keep the session in `running`, and the `session.status_idle` event might not arrive. The planner's display shouldn't depend on that event alone.